Before a consultancy's proposal writers start using a new add-on for US government contracting research, the developer who supports them wants an inventory. She needs to know how many tools it hands to an AI agent and what each is called, so her internal setup notes are exact.

The add-on is Tango, a plugin in the Claude marketplace that searches US government contracting data. Its listing names four tools that the Tango server provides:

```
resolve
search
search_opportunities
get_details
```

Two of the names begin with the same word, so she records `search` and `search_opportunities` as separate entries. The remaining two are `resolve` and `get_details`. All four are written in lowercase, with an underscore joining the words in the two longer names, and she copies them into her notes in that form.